Before sizing an expected saving on the Claude API, a developer needs up-to-date numbers, because each model release changes the per-model figures. Anthropic's Pricing and Cost Optimization pages hold them, and fetching both is a required step of the `/claude-api cost-optimize` workflow. Even current published results are only directional, so the project's own validation loop is what confirms that a saving actually holds for its workload.